**How can I tell that a replacement connect token was actually written on a Docker Compose host? I'm switching our Claude Enterprise MCP tunnel to the right ID.**

Use the command that writes the token and lists the file in one go. Run it from the install's deployment directory and enter the token an Owner gave you from the correct tunnel's page:

```bash
(
  sudo -v && printf 'Connect token: ' && read -rs TOKEN; echo
  [ -n "$TOKEN" ] && printf %s "$TOKEN" |
    sudo install -m 0400 -o 65532 -g 65532 /dev/stdin data/connect-token &&
    sudo ls -l data/connect-token
)
```

The token lands in `data/connect-token` with mode `0400`, owned by user and group `65532`. A successful write lists the current time and a size above zero. On an added host, wait until a later deployment step asks for this.